**Decision guide: choosing role and status filters for organization invites**

The Claude API's beta List Invites endpoint, `GET /v1/organizations/invites`, has two repeatable filters, `roles[]` and `statuses[]`. Repeatable means the parameter can appear several times in one request. The values given to one parameter are OR'ed, so an invite passes that filter when it matches any of them.

**Which kind of organization do you have?** The answer decides what `roles[]` accepts. The filter keeps invites whose `role` equals one of the supplied values.

- A Console or API organization accepts `user`, `developer`, `billing`, `admin` and `claude_code_user`.
- A Claude Enterprise organization accepts `user`, `owner`, `primary_owner`, `membership_admin` and `managed`.

Only `user` is on both lists. A script meant for both organization types therefore needs a separate role list for each whenever it filters on anything else.

**Which invite states do you need?** `statuses[]` accepts `accepted`, `expired` and `pending`.

- For pending invites only, send `statuses[]=pending`.
- For everything other than accepted invites, send `pending` and `expired` together.
- For all three states, leave the parameter out, since omitting it returns `pending`, `accepted` and `expired` invites alike.

This curl request, written for a Console organization, lists invites for either the `developer` or the `claude_code_user` role:

```bash
curl -G https://api.anthropic.com/v1/organizations/invites \
    -d 'roles[]=developer' \
    -d 'roles[]=claude_code_user' \
    -H 'anthropic-version: 2026-10-21' \
    -H "Authorization: Bearer $ANTHROPIC_API_KEY"
```

Because it has no `statuses[]` parameter, the results can include invites in any of the three states.